**Reaching MCP servers in a private network from Anthropic**

When MCP servers run inside a private network, Anthropic can reach them through an MCP tunnel. Teams that manage their Anthropic organization as code can refer to such a tunnel from Terraform. The official Anthropic Terraform provider, installed by `terraform init` for any configuration that uses the source address below, models the tunnel as a data source called `anthropic_beta_tunnel`. That provider is beta pre-release software.

```hcl
source = "anthropics/anthropic"
```